The validate-data skill in Anthropic's Data Analyst plugin tells Claude that the improvements it suggests for an analysis should be specific and actionable. Four kinds are listed: additional analyses that would strengthen the conclusions, caveats or limitations that should be noted, better visualizations or framings for key points, and missing context that stakeholders would want. Suggesting improvements is step 7 of the skill's eight-step review.